`sandbox.enabled` together with `sandbox.failIfUnavailable`, two Claude Code managed settings, makes Cowork (local mode) tasks fail on Windows with the error "Sandbox required but unavailable". The keys affect Cowork in Claude Desktop because it runs Claude Code on the member's computer and reads the managed settings stored there. As with the other Claude Code keys apart from `cleanupPeriodDays`, they stop applying when the Claude Desktop policy sets `requireCoworkFullVmSandbox` to `true`.